**Q: We send `fine-grained-tool-streaming-2025-05-14` on all our streaming Claude API calls. Will it give us incremental arguments for the browser use tool too?**

No, it will make the request fail. Client toolsets, which are `browser_toolset_20260801` and `computer_toolset_20260801` on the Messages API, don't support that beta header, and the API rejects the combination with an `invalid_request_error`. Remove the header from requests that declare either toolset.

Streaming itself still works. When you stream, the `input` for each member tool (an individual tool in the set, such as `screenshot`) arrives as one complete `input_json_delta`. A member's parameters therefore reach your code all at once and not in fragments.